A recipe-publishing platform calls Claude through Amazon Bedrock and wants to tell qualified client brands that their data is no longer retained. Its developer expects one click in a portal to finish the job.

On any cloud platform, offering zero data retention (ZDR) to end customers begins with a conversation. The company contacts its Anthropic account team before accepting the Platform Zero Data Retention terms, because the team might need to set up access first. After acceptance, the company waits for the team to confirm that ZDR is on for that platform. Until then, it doesn't rely on ZDR there and doesn't move eligible traffic to that platform.

Amazon Bedrock might need a further step: the company might also have to opt in at AWS after it accepts the terms.